`key_features` is a context entry passed to the orchestrator in the Claude Cookbook orchestrator-workers tutorial (Python, December 19, 2024):

```python
results = orchestrator.process(
    task="Write a product description for a new eco-friendly water bottle",
    context={
        "target_audience": "environmentally conscious millennials",
        "key_features": ["plastic-free", "insulated", "lifetime warranty"],
    },
)
```

Although "plastic-free" was on that list, the sample run's lifestyle worker LLM described a recycled-plastic bottle, and the technical worker specified a recycled polypropylene cap. Neither the orchestrator nor the worker prompt template includes a `{key_features}` or `{target_audience}` placeholder.